**Is `content[0]` always Claude's text after a tool round trip?**

*My chat UI renders the first content block as the reply. It broke on a Claude API turn that used `web_fetch` and my own shell tool together. Why?*

In that turn Claude called a server tool (one Anthropic runs) directly, alongside a client tool (one your code runs), so the API held the fetch back until you returned your `tool_result` blocks. The response to that follow-up opens with the postponed tool's result, here a `web_fetch_tool_result` block. Claude's new content comes after it, and the response carries a fresh `stop_reason` such as `end_turn`:

```json
{
  "stop_reason": "end_turn",
  "content": [
    { "type": "web_fetch_tool_result", "tool_use_id": "srvtoolu_01HxbWnMRmbWyMfUtJKC45rA", "content": { "type": "web_fetch_result" } },
    { "type": "text", "text": "The article argues that..." }
  ]
}
```

The result's inner fields are trimmed above. Pick blocks by `type` when rendering.